**Zoom Video SDK joins are failing for us. What should we check on the auth side?**

Start with where the token comes from. The Video SDK triage intake, a reference in the Zoom plugin for Claude, devotes its third step to auth, meaning the signature/JWT, and that step has two checks. The first is to confirm that the signature/JWT is generated server-side. The second applies when joins fail, which is your case: confirm the token's expiry and look for clock skew, a mismatch between system clocks. Failing joins are also one of the five symptom categories that the intake uses to sort Video SDK problems.